The CTO of a small game studio has a board meeting on Friday and wants to show how much the team uses Claude Code and what it costs. The studio is an API customer on the Claude Console.

The Claude Code dashboard at platform.claude.com/claude-code shows what she needs:

- **Lines of code accepted**: lines the Edit and Write tools added or removed in accepted edits
- **Suggestion accept rate**: the share of Edit, Write, and NotebookEdit permission decisions that were approvals
- **Active users** and **Sessions**: daily counts
- **Spend**: daily API costs in dollars

She should be careful with the last one. Spend figures in this Console dashboard are estimates meant for analytics, so for the real amount on her slide she should use the Cost page.